Having deployed the assistant and noted its id, a portal developer at a cookware seller now wants to start an actual conversation with it. For the Managed Agents merchant agent in the anthropics/commerce-agents repository, a conversation is a session, and a session needs two more things: an environment, and a vault that holds the credential for the business's MCP server. The platform matches the vault entry to the manifest's server by URL. The session is created with this request, where `H` is a bash array of the API headers:

```bash
curl -sS https://api.anthropic.com/v1/sessions "${H[@]}" -d '{"agent": "<AGENT_ID>",
  "environment_id": "<ENVIRONMENT_ID>", "vault_ids": ["<VAULT_ID>"]}'
```

From then on, the portal posts `user.message` events to the session and reads the session's event stream for the agent's responses.